**Four misconceptions about a perfect preserved-thinking score**

On models with preserved thinking, including Claude Fable 5.2, Claude Mythos 5.1 and Sonnet 5.5+, the Claude API checks that each replayed `thinking` block still matches the `system` prompt, `tools` and messages that came before it. Teams test their request-building code (the harness) by replaying a slice of captured conversations and counting breaks. Several beliefs about the result are false.

*"Zero breaks means the harness is correct."* Only if the slice replays thinking blocks on most turns. A slice that replays none scores perfectly and demonstrates nothing, and one that replays thinking rarely is also a broken measurement.

*"Every request in the slice is a test."* Opening requests are not, since a conversation has no prior thinking to replay at that point. Requests from a harness that removes thinking before sending are not tests either: with no blocks present, the check has no work to do.

*"Old captures will do, because the harness code is unchanged."* The model that made the capture matters. Thinking blocks from a model without preserved thinking contain no record of their conversation, so replaying them cannot expose a prefix break. The slice has to be captured on the target model.

*"Our real traffic barely thinks, so we pass."* When production truly carries little thinking, the absence of breaks describes how seldom the integration meets the check. That is a finding about exposure and belongs in the report under that name. Whether the harness rewrites earlier turns remains untested.